**Q: Can Claude actually read numbers off a chart, or does it only give a vague description of the picture?**

It can answer fairly detailed questions about charts, graphs and whole slide decks. The Claude Cookbook recipe "Working with charts, graphs, and slide decks" (published March 3, 2024), whose code calls `claude-sonnet-5-5` through the Claude API, demonstrates this with a PDF page from Carvana's 2021 annual report. Claude read a value off a chart (2020 revenue of $5,587 million), computed a difference between years (311 − 4 = 307 markets added from 2014 to 2021), and divided one charted metric by another ($365 million ÷ 18,761 units, about $19,455 per unit in 2016). The recipe warns that the division question occasionally comes back with an arithmetic mistake, and it suggests giving Claude a calculator tool.